Six months after release, open-source maintainer Ingrid has a backlog for her Claude Code slash command: a crash on unusual input, a planned breaking change and several unanswered suggestions. She wonders what she owes her users.

The plugin-dev plugin's command-development skill (anthropics/claude-plugins-official) defines three relevant Marketplace Success principles in `marketplace-considerations.md`. Reliable means tested thoroughly and handling edge cases. Maintainable means versioned, updated regularly and supported. User-focused means great UX (user experience) and being responsive to feedback.

The file's sample version strategy sorts her backlog. Bug fixes go in a patch (x.y.Z), backward-compatible features in a minor release (x.Y.0), and breaking changes in a major release (X.0.0) with a migration guide. Its feedback example ends a command by inviting an emoji rating or `/command feedback`.